**My understanding is that ppt-template-creator doesn't do the generic skill scaffolding itself and leans on another skill. Have I got that right?**

Yes. In Anthropic's anthropics/financial-services repository, ppt-template-creator keeps its attention on PowerPoint-specific patterns, such as layouts, placeholders and slide dimensions, and hands the generic work to a separate skill called `skill-creator`. That handoff covers three things. For general skill-building best practices, ppt-template-creator simply refers you to `skill-creator`. In step 3 of its workflow, `skill-creator` initializes the new skill and sets up its structure. In step 7, `skill-creator` packages the finished result into a .skill file. Analyzing the template, copying it into the skill and writing the PowerPoint-specific SKILL.md are the parts that ppt-template-creator describes itself.